Long model replies can fail on a self-hosted Claude Managed Agents server whose calls go through a model gateway that you operate. One cause is a gateway that holds back a streamed reply and doesn't relay it as it comes in. To avoid that failure, check the gateway's handling of streaming: it needs to hand streamed replies to the server as soon as it receives them.